**Where OAuth tokens and business logic live in an in-meeting Zoom App**

OAuth token exchange, token storage (Redis), REST API calls and business logic all belong on an Express/Node.js server in the design recommended for in-meeting Zoom Apps. The client half is loaded in the Zoom embedded browser, where the `@zoom/appssdk` package supplies `zoomSdk.config()` and `zoomSdk.getMeetingContext()`, and a request such as `fetch('/api/data')` carries calls across to the server. This two-part layout is the architecture given in the Zoom plugin's In-Meeting Apps guide, kept in Anthropic's `knowledge-work-plugins` repository.